**`betaTool` in the Anthropic TypeScript SDK**

`betaTool` defines a tool whose input schema is plain JSON Schema. This beta helper is imported from `@anthropic-ai/sdk/helpers/beta/json-schema` in the Anthropic TypeScript SDK. It reads the JSON Schema given as `inputSchema` and infers from it the type of the `input` argument that the tool's `run` function receives, so that type doesn't have to be declared by hand.

```ts
import { betaTool } from '@anthropic-ai/sdk/helpers/beta/json-schema';

const addTool = betaTool({
  name: 'add',
  inputSchema: {
    type: 'object',
    properties: { a: { type: 'number' }, b: { type: 'number' } },
    required: ['a', 'b'],
  },
  description: 'Add two numbers',
  run: (input) => String(input.a + input.b),
});
```